**Only want to rename a Claude Tag credential. Will the hosts and secret survive?**

Yes. An update in the Claude Tag API (beta, Claude Enterprise organizations only) keeps each field that you leave out, and a sent `display_name` replaces the name. This body for `POST /credentials/{credential_id}`, under the Bundle's URL, is enough:

```json
{"display_name": "CRM production"}
```

If you do include `auth`, the object that holds the secret and its settings, it must contain the credential's `type`. That value can't change. Moving to another type, say from `bearer` to `oauth2_jwt_bearer`, means deleting the credential and adding another. Updates work only on credentials whose `read_only` field isn't `true`.